**Keeping a plugin's token out of `settings.json`**

When a Claude Code plugin asks its user for a token or password, the author can have the typed characters hidden in the configuration dialog and the saved value placed in Claude Code's credential store instead of `settings.json`. One field on the option turns on both behaviors. In the plugin manifest, `.claude-plugin/plugin.json`, the option's entry under `userConfig` is marked `"sensitive": true`.

```json
"userConfig": {
  "api_token": {
    "type": "string",
    "title": "API token",
    "description": "Token for your team's API",
    "sensitive": true
  }
}
```